One or two fixed parameters is rated "Just Right" for a research project; more than two is "Too Many," and zero is "Too Few" because the project is too broad. A fixed parameter here is a project choice that cannot change. These thresholds belong to the diagnostic summary of the Parameter Fixation Strategy skill in Anthropic's bio-research plugin, which also asks for the single most important fixed parameter and why it was fixed, whether expertise, passion, resources or something else.